**Q: New rep here. What do I type to get Claude to use the Common Room watchlist skill?**

Ordinary questions about your accounts or champions are enough. The watchlist skill in the partner-built Common Room plugin (anthropics/knowledge-work-plugins) lists these trigger phrases in its description:

- "what changed on my accounts"
- "anything new on my accounts this week"
- "which of our champions changed jobs"
- "watch these accounts"
- "track my champions"
- "what should I work on today"

These requests lead into the skill's workflow, which checks your accounts and champions in Common Room for changes such as web visits, hiring, news and job moves, then ranks what needs action.